Working with APIs and API documentation by way of natural conversation is the purpose given for one listing in the Claude marketplace on claude.com. That listing sums up its scope in three verbs, with the tagline "Build, govern, and document APIs," and it offers an "Add to Claude" option. The name on the listing is Swagger.